**Starting from zero with `"default_config": { "enabled": false }`**

`"default_config": { "enabled": false }` on an `mcp_toolset` in Claude Managed Agents (beta) leaves the tools of a Model Context Protocol (MCP) server off unless `configs` enables them by name:

```json
{
  "type": "mcp_toolset",
  "mcp_server_name": "github",
  "default_config": { "enabled": false },
  "configs": [{ "name": "add_issue_comment", "enabled": true }]
}
```

This suits a server with many tools when the agent needs a few. It also keeps tools that the server's operator adds switched off until you have reviewed them.